**Q: We post a team chat update during and after each Claude batch. Where do numbers like "still running" and "failed" come from in Python?**

They come from `request_counts` on the batch object that the Anthropic Python SDK returns for the Message Batches API. While you poll, `batch.request_counts.processing` tells you how many requests are still being processed. After the batch has ended, `batch.request_counts.succeeded` and `batch.request_counts.errored` give the totals for your final message.

```python
batch = client.messages.batches.retrieve(message_batch.id)
counts = batch.request_counts

if batch.processing_status == "ended":
    print(f"Succeeded: {counts.succeeded}, errored: {counts.errored}")
else:
    print(f"Still processing: {counts.processing}")
```

Call `retrieve` again before every update so that the counts you post are current.